A Safety Case object in Anthropic's Safety Cases API, a beta part of the Compliance API, includes `organization_id`, `workspace_id`, `status`, `created_at`, `updated_at`, `policy_categories`, `enforcement_action` and `transcripts`. In the sample response, `policy_categories` is `["cyber"]` and `enforcement_action` is `null`. The `transcripts` array lists the flagged messages. Anthropic can add fields, `policy_categories` values, `enforcement_action` types and close reasons, so a parser should accept the ones that it doesn't know.